Two behaviors in Claude Desktop on 3P, the third-party deployment, trace back to one setting. First, a live artifact prompts for every tool call, except where the organization itself provides the MCP server and gives the tool the `allow` policy. Second, the built-in browser lets Claude open a saved private-network site unasked, while reading or acting on that site needs a prompt. Both occur when an administrator has switched off "Allow persistent tool approvals", the managed-configuration key `mcpPersistentAlwaysAllowEnabled`.